Forced tool use, in which the request's `tool_choice` makes Claude call a tool, is compatible with adaptive thinking (`thinking: {"type": "adaptive"}`) on the Claude API. Some models are exceptions, and Anthropic lists them under "Forcing tool use". On a model that accepts the combination, the forced call skips thinking. The tool call is the first item in the response, and no `thinking` block comes back. This differs from manual extended thinking (`type: "enabled"`), which supports only the `auto` and `none` tool choices.